**I'm new to the code-modernization plugin and need to book time with our domain expert. How long does the business rule review take, and will I know the size up front?**

You will. The `modernize-review` command of this Claude Code plugin tells Claude to say how many rules will be asked, and it puts the pace at about a minute per ten rules. The count depends on the scope you pass (`flagged`, `p0` or `all`) and excludes rules that were already decided in `RULE_REVIEWS.json`. If no rule is left to ask about, the command tells Claude to say so and give you the next command to run.